**Chunks made of overlapping sentence groups**

A middle-ground way to chunk documents for Retrieval Augmented Generation (RAG) with Claude on Vertex AI is to bundle up to five sentences per chunk and carry one sentence over to the next. With those default values the starting position moves forward four sentences each time. A regular expression finds the sentence breaks, and `' '.join` reassembles each group. This is sentence-based chunking, written in Python as `chunk_by_sentence`:

```python
import re

def chunk_by_sentence(text, max_sentences_per_chunk=5, overlap_sentences=1):
    sentences = re.split(r'(?<=[.!?])\s+', text)
    chunks = []
    start_idx = 0
    while start_idx < len(sentences):
        end_idx = min(start_idx + max_sentences_per_chunk, len(sentences))
        current_chunk = sentences[start_idx:end_idx]
        chunks.append(' '.join(current_chunk))
        start_idx += max_sentences_per_chunk - overlap_sentences
        if start_idx < 0:
            start_idx = 0
    return chunks
```